The `headers` parameter of the Claude API's Update a Telemetry Destination endpoint is a map that the API merges by name into the destination's delivery headers. Names compare case-insensitively. A string value sets or replaces a header, a `null` value removes it, and headers missing from the map don't change. Any request that sets a value must include `endpoint_url` as well, and the destination's current URL is accepted there. With example names:

```json
{
  "endpoint_url": "https://otel.example.com",
  "headers": {"x-collector-token": "NEW_VALUE", "x-old-token": null}
}
```